**Reading the "must be greater than the session's consumed list cost" rejection**

`budget.max_list_cost must be greater than the session's consumed list cost` is the message on a 400 error from Claude Managed Agents (beta). It answers a session update whose new cap is equal to or below the amount already consumed at public list rates. The direction of the change is not the problem, as a cap may go up or down. To fix the request, resend it with a `max_list_cost` strictly above the consumed cost.